**Q: Checking my understanding of the `.env` for the Chat SDK × Claude Managed Agents quickstart: the two IDs are mandatory, but the API key can be left out?**

Correct, provided you have logged in with `ant auth login`. In `managed-agents/chat-sdk` (anthropics/claude-quickstarts), the npm scripts read every setting from `.env` via `--env-file-if-exists`. The required variables are `CLAUDE_AGENT_ID`, the analyst agent, and `CLAUDE_ENVIRONMENT_ID`, the agent's sandbox environment. Both values are printed by `npm run setup`. `ANTHROPIC_API_KEY` is marked optional because the SDK discovers CLI credentials after `ant auth login`.